**Short version wanted: every way to get upfront type checks on responses, Anthropic Java SDK.**

There are three, from narrowest to widest. Each one checks in advance that a response is completely well-typed. Without them, the SDK throws `AnthropicInvalidDataException` only when you directly access a mismatched property.

For a single response object, call `validate()`:

```java
Message message = client.messages().create(params).validate();
```

For a single request, pass request options:

```java
Message message = client
    .messages()
    .create(params, RequestOptions.builder()
        .responseValidation(true)
        .build());
```

For all method calls, make it the client's default:

```java
AnthropicClient client = AnthropicOkHttpClient.builder()
    .fromEnv()
    .responseValidation(true)
    .build();
```

Pick the scope that matches how much of your application needs the check.